**Vault credential endpoints (Claude API beta)**

Credential endpoints in the Claude API beta are nested under a vault, so the paths begin with `/v1/vaults/{vault_id}`. On the `/credentials` collection, `POST` creates a credential and `GET` lists them. A single credential, identified by `{credential_id}`, can be retrieved, updated, deleted or archived.

```
POST   /v1/vaults/{vault_id}/credentials
GET    /v1/vaults/{vault_id}/credentials
GET    /v1/vaults/{vault_id}/credentials/{credential_id}
POST   /v1/vaults/{vault_id}/credentials/{credential_id}
DELETE /v1/vaults/{vault_id}/credentials/{credential_id}
POST   /v1/vaults/{vault_id}/credentials/{credential_id}/archive
```